**Full example of an Anthropic federation rule for a SPIRE workload? And how does the workload reference it?**

This Workload Identity Federation rule maps one SPIFFE ID to an Anthropic service account for Claude API access:

```json
{
  "name": "spire-inference-worker",
  "issuer_id": "fdis_...",
  "match": {
    "subject_prefix": "spiffe://prod.example.com/ns/inference/sa/worker",
    "audience": "https://api.anthropic.com"
  },
  "target": {
    "type": "service_account",
    "service_account_id": "svac_..."
  },
  "workspace_id": "wrkspc_...",
  "oauth_scope": "workspace:developer",
  "token_lifetime_seconds": 600
}
```

`issuer_id` names the registered federation issuer, `match` tests the token's subject and audience, and `target` names the service account. The same values apply whether you use the Claude Console wizard or the Admin API. The created rule has an ID of the form `fdrl_...`. Put that ID in the workload's `ANTHROPIC_FEDERATION_RULE_ID` environment variable.